Agents that work inside project and ticket workflows appear among the customer examples Anthropic gives for Claude Managed Agents. In one, developer agents were placed into Jira workflows, and Anthropic credits that to Atlassian. In another, agents pick up tasks within projects; these are the AI Teammates that Asana built on Managed Agents.